**Onboarding note: how we assign Claude models to new jobs**

Welcome to the team. You will be picking models on Claude Platform soon, so here is the starting map.

Most agent workloads begin on the newest Claude Opus model at its default effort level. Treat that as a first measurement, and run it on the job's own tasks before committing.

Jobs with high volume or tight latency, where we can check the outputs, go to Claude Haiku 5.5. It gives up a few points of accuracy and costs far less. On GPQA Diamond at `medium`, its default effort, Haiku 5.5 reached 85%, while Claude Opus 5.5 and Claude Sonnet 5.5 each reached 91%. A correct answer from Haiku 5.5 cost about a twentieth of one from Opus 5.5 and about a tenth of one from Sonnet 5.5. In a single run over 79 Claude Managed Agents tasks at `medium`, 93% of its attempts passed, at about $0.011 USD per passed attempt.

Look at what a cheap model misses before you route work to it. The failed tasks decide its real bill: we pay for the failed attempt's tokens, for the retry, and for any downstream damage. When most of a job is easy and a small share is hard, consider a multimodel strategy. Those strategies put frontier intelligence on the hard tasks and avoid frontier rates on the rest.

Claude Fable 5.2, the frontier model, is for demanding reasoning and long-horizon agentic work, or for a job whose evals still fall short on the newest Opus at higher effort. Some models have data retention requirements, and Fable 5.2 is one of them. Check a model's requirements before you send it even a trial request.